Two active ad sets aimed at the same people can end up competing in one auction. To find such pairs in a Facebook and Instagram account, their targeting can be compared on location, age, custom and lookalike audiences, exclusions and interests. Meta Ads Skills by PaidSync.ai, a plugin on the Claude marketplace, runs that comparison and flags the competing pairs with its `meta-audience-overlap` skill.